# `--oauth-debug`

`--oauth-debug` makes the MCP Inspector CLI, or `mcpdo connect`, print each OAuth step to stderr as it happens, even under `--quiet`. The output covers the metadata URLs and their statuses, the client registration request and response, the authorization URL, and the token request and response. Tokens, codes, verifiers and client secrets are redacted.

```bash
mcp-inspector --cli --transport http --server-url https://api.example/mcp \
  --oauth-debug --method tools/list
```